Kenji is building a timeline for a newsroom's fact-checking agent and wants a separate icon for each kind of thing the agent does. Until now he has added cases only when an unknown entry broke the page.

For Managed Agents sessions on Amazon Bedrock, the beta List Events endpoint defines eleven agent event types, which he can cover up front:

- `agent.message` and `agent.thinking`
- `agent.tool_use`, `agent.tool_result` and `agent.custom_tool_use`
- `agent.mcp_tool_use`, `agent.mcp_tool_result` and `agent.mcp_elicitation`
- `agent.thread_message_received`, `agent.thread_message_sent` and `agent.thread_context_compacted`

Each value appears in an event's `type` field and works in the `types[]` filter. Naming `agent.mcp_elicitation` there fails with a 400 error if the service does not support MCP elicitation. Kenji also handles `user.tool_result`, because a built-in tool's result can arrive under that type instead of `agent.tool_result`.